**`SDKConversationResetMessage` in the published typings (TypeScript Agent SDK)**

`SDKConversationResetMessage`, the message for a conversation that is replaced without ending the session, is declared in the Claude Agent SDK's published typings in Claude Code v2.1.203 and later. Before v2.1.203, `SDKMessage` referenced the type without declaring it. As a result, narrowing like the check below failed to typecheck when `skipLibCheck` was disabled.

```typescript
if (message.type === "conversation_reset") {
  console.log(message.new_conversation_id);
}
```